A watchdog thread is one tool for cancelling an overlong request in a custom Python loop that polls Claude Managed Agents events, and `asyncio.wait_for()` wrapped around async `httpx` is another. Such a mechanism is necessary for a hard deadline because `requests` and `httpx` both lack a built-in total wall-clock timeout. The loop itself tracks elapsed time with `time.monotonic()` and breaks or cancels when a single request exceeds the time budget you chose.